# Memo to the gateway team: what will arrive after the SDK upgrades

Our applications are moving to the Anthropic SDK releases for Claude API version `2026-10-21` and to the `ant` CLI 2.0.0. Keys will reach you as `Authorization: Bearer <key>` where you now see `X-Api-Key: <key>`. The Claude API accepts both forms; please update any gateway rule that reads or sets `X-Api-Key`. Application teams will update their own middleware, log filters and test stubs.

**CLI traffic.** Scripts reach you through `--base-url` or `ANTHROPIC_BASE_URL`. A key from `ANTHROPIC_API_KEY` or piped to `--api-key-stdin` will be in `Authorization`, so read it there. With `--debug`, the request log prints `Authorization: Bearer <REDACTED>`.

**AWS clients that switch.** The key option and `ANTHROPIC_AWS_API_KEY` move to the bearer form for Python `AnthropicAWS` (`api_key`), TypeScript `@anthropic-ai/aws-sdk` (`apiKey`), Go `aws.ClientConfig` (`APIKey`), PHP `Anthropic\Aws\Client` (`apiKey`) and Ruby `Anthropic::AWSClient` (`api_key:`). C# follows with `ApiKey` in `AwsClientOptions`, in the `Anthropic.Aws` release that depends on v13.

**Foundry clients use `X-Api-Key`.** Keep any rule that serves Python `AnthropicFoundry`, `apiKey` in TypeScript `@anthropic-ai/foundry-sdk`, C# `AnthropicFoundryApiKeyCredentials`, Go `foundry.ClientConfig` `APIKey` (or `ANTHROPIC_FOUNDRY_API_KEY`), the Java `FoundryBackend` builder, PHP `Anthropic\Foundry\Client` or Ruby `Anthropic::FoundryClient`.

**Clients that look the same as before.** These were sending bearer tokens already: Python `AnthropicBedrockMantle`, TypeScript `@anthropic-ai/bedrock-sdk`, C# `MantleAwsClientOptions`, Go `bedrock.MantleClientConfig`, PHP `Anthropic\Bedrock\MantleClient`, Ruby `Anthropic::BedrockMantleClient`, and the Java `AwsBackend`, `BedrockBackend` and `BedrockMantleBackend` builders. Java's AWS builder belongs in this group, unlike the AWS clients of the other languages.